An education startup generates hundreds of practice explanations with a language model, and two part-time tutors cannot review them all. The founder wonders whether another model could do the first pass.

Claude can serve as the grader. The Claude documentation used in the Claude Cookbook guide "Retrieval augmented generation" (July 2, 2024) described grading LLM outputs with three ingredients:

1. Give Claude the output to be graded.
2. Give it a detailed rubric, meaning the criteria the output must meet.
3. Ask it to evaluate the output against the rubric to determine correctness.

The founder would have the tutors write the rubric, then send it with each explanation. The guide itself used model-based grading: in its recorded run, Claude 3.5 Sonnet judged answers from Claude 3 Haiku against reference answers and returned an explanation with a `true` or `false` verdict.